**Worked example: reading and then updating one clinical note in Zoom**

A developer is building a Zoom integration that must fetch a particular clinical note and later change it. She is working with the Zoom plugin, a partner-built Claude plugin in Anthropic's knowledge-work-plugins GitHub repository, and opens `skills/rest-api/references/healthcare.md` in its rest-api skill. By its own description, this file is the authoritative endpoint inventory for Healthcare and mirrors the official Zoom API Hub OpenAPI document for that product area.

Both of the operations she needs sit on the same path, where `{noteId}` is the placeholder for the note in question:

```
GET   /clinical_notes/notes/{noteId}
PATCH /clinical_notes/notes/{noteId}
```

The GET request is summarized as "Get a Clinical Note" and has the operation ID `GetaClinicalNote`. The PATCH request is summarized as "Update a Clinical Note" and has the operation ID `UpdateClinicalNote`. Her integration would call the first to retrieve the note and the second to update it.

One question remains before she writes any code: which scopes each call requires. The endpoint table does not answer it, since its columns are method, endpoint, summary and operation ID. The file's notes explain that Zoom defines scope names per operation and frequently uses granular ones, and they advise checking the API Hub operation page for the exact scopes before implementation. Because scopes attach to operations, a shared path does not settle the matter, so she looks up two pages on the Zoom API Hub, one for `GetaClinicalNote` and one for `UpdateClinicalNote`.